A passing `doctor` check on a Claude Enterprise MCP tunnel client confirms that the client reaches Anthropic through the network's HTTP forward proxy. The output covers two `relay.anthropic.com` hostnames. For each one, look for a `path` line that names the forward proxy and an `auth` line that begins with `OK`. When any of these is absent, go no further: correct the cause, then repeat the command.